A beekeeping supply shop's agent was partway through rewriting shipping FAQs when it went quiet. The developer's on-call alert labeled it a crash, yet the session shows as idle with the stop reason `budget_reached`.

That value has a specific meaning in Claude Managed Agents (beta). The session was created with a `budget`, a hard ceiling on its consumption priced at public list rates, and its running total reached the `max_list_cost` set there. On reaching the cap, a session stops issuing new model requests, pauses, and goes idle with `budget_reached`. The alerting code should report this case as "spending cap hit." The final list cost may sit a fraction past the cap, because the request that crossed it was allowed to complete. Since this session had a budget from creation, the developer can still change or remove that budget.